When a device causes, or is associated with, a death, a life-threatening problem or a serious adverse effect on health or safety, the regulatory question is whether the investigational plan or application, supplementary ones included, had already identified it in nature, severity or degree of incidence. If it had not, the event falls under a defined term, as does any other unanticipated serious device-associated problem relating to subjects' rights, safety or welfare. 21 CFR 812.3(s) calls this an unanticipated adverse device effect, and the NIH/FDA clinical protocol template in Anthropic's clinical-trial-protocol skill cites it in Section 8.3.2.